The Private Equity plugin for Claude provides these slash commands:

- `/ai-readiness` scans the portfolio for the highest-leverage AI opportunities.
- `/dd-checklist` generates a due diligence checklist.
- `/dd-prep` preps for a diligence meeting or expert call.
- `/ic-memo` drafts an investment committee memo.
- `/portfolio` reviews portfolio company performance.
- `/returns` builds IRR/MOIC sensitivity tables, where IRR is internal rate of return and MOIC is multiple on invested capital.